**We summarize support tickets against one long product manual. Batching already halves the bill. Would caching the manual cancel out that discount or add to it?**

It can add to it. Claude's Message Batches API cuts costs by 50 percent and also supports prompt caching, where shared content such as your manual is marked with a `cache_control` block. The pricing discounts from the two features can stack, giving greater savings than batching alone.

The caveat is reliability. Batch requests are processed asynchronously and concurrently, so cache hits are provided on a best-effort basis only. Some tickets may hit the cached manual while others miss, and typical hit rates run from 30 percent to 98 percent depending on traffic patterns.